**Overview: Anthropic Programs for Owners, Developers and Students**

Alongside Claude products, Anthropic runs tours and programs for particular groups of users. Small business owners, open source developers and students in higher education each appear in one.

Small business owners are the audience for the Claude SMB tour. Anthropic announced the next leg of the tour together with new Claude for Small Business workflows and integrations, which are intended to help owners run and grow their business. That leg offers two formats, free partner webinars and community-run workshops. Lina Ochman, Head of U.S. SMB at Anthropic, shared what she learned during the tour in a piece called "What 1,000 small business owners taught us about AI."

For developers there is the Claude for Open Source program, which counts MacCoss Lab among its participants. Brendan MacLean of that lab also holds the title of Claude Developer Ambassador. He took the methodology that brings new developers up to speed on the lab's 700,000-line codebase and applied it to Claude Code, treating the tool like a new developer.

Students were addressed at the launch of Claude for Education, the version of Claude tailored for higher education institutions. New programs for students arrived with it, as did Learning mode. Three institutions had campus-wide access at launch: Champlain College, Northeastern University, and the London School of Economics and Political Science.

Each case connects to a named product. The SMB tour's next leg was announced with Claude for Small Business updates, MacLean's work involved Claude Code, and the student programs launched with Claude for Education.